Hoping to see inside a future agent's runs, the developer of a garden-center plant advice kiosk proposes moving from Amazon Bedrock (bedrock-runtime) to Amazon Bedrock. The kiosk currently sends Messages API requests, and the planned agent would use Managed Agents.

The move would not change which APIs can be traced. OpenTelemetry tracing, a vendor-neutral standard that records each request as a trace of steps called spans, has identical API support on the two Bedrock options. Each lists the Messages API as available on all models, and neither lists Managed Agents. The same holds when switching in the opposite direction.

The kiosk's existing requests are therefore traceable on either option, for debugging failures or tracking latency and token spend. To trace Managed Agents sessions while staying on AWS, the developer should look at Claude Platform on AWS, which lists both the Messages API and Managed Agents for all models.